# The MCP Inspector in the Python MCP SDK

A Model Context Protocol (MCP) server exposes capabilities such as tools, and a developer building one needs a way to exercise them before any full application is attached. The Python MCP SDK includes a tool for this purpose, the MCP Inspector. It is built in, it runs in a browser, and it lets a developer debug and test the server in real time.

Although it is launched from a Python project, the inspector has a requirement outside Python: Node.js 22.19 or later must be available.

Tool testing happens in the Tools tab, which lists every tool the server makes available. Selecting an entry brings up that tool's details along with its input fields. On a document server, for example, the list might hold `read_doc_contents` and `edit_document`, and choosing the first would present a `doc_id` field.

Once a tool has run, the inspector reports two things: whether the call succeeded, and the actual data that came back. Having both lets the developer confirm that the call completed and that the output is what was expected.

The inspector can take the place of separate test scripts or a connection to a full application. With it, a developer can iterate quickly on tool implementations, try edge cases and error conditions, verify how tools interact and how state is managed, and debug problems as they occur. Because the feedback is immediate, issues tend to surface early in development.